# Design Review: A Cost and Activity Dashboard for Claude Desktop on 3P

A platform team drafted a dashboard fed by its own OpenTelemetry collector. The company runs Claude Desktop on third-party (3P) with Amazon Bedrock as the inference provider. These are the reviewer's comments on four statements in the draft.

**Draft: "To see who ran a session, we will ask Anthropic for user identifiers from its telemetry."**
This needs to change. The user attribution attributes, `enduser.id` and `process.owner`, are absent from the telemetry that goes to Anthropic. The app attaches them only to the OpenTelemetry export, so read them from your collector.

**Draft: "Turning on content capture means that Anthropic gets a copy of the captured content."**
That is incorrect. Content capture, the part of the export that carries content, has one destination: the `otlpEndpoint` that the team configures. Anthropic does not receive that content.

**Draft: "We need costs split by project, so we will build that logic ourselves."**
Look at Tags first. Tags report what work costs according to a tag that the organization defines, and a tag per project is one way to use them. Note in the design that the feature is in beta.

**Draft: "A panel will show EDR status from the EDR install events."**
Narrow the panel's title. EDR means endpoint detection and response, and these events hold what Claude's virtual machine reports about an EDR sensor's install. A title such as "EDR sensor install reports" matches the data.

**Outcome.** The revised design takes user attributes, captured content, tagged costs, and EDR install events from the team's collector, and it labels the cost panel as depending on a beta feature.